**Just started with Claude Code. Where do my team's coding standards go so they carry over between sessions?**

Put them in a CLAUDE.md file. In Claude Code, CLAUDE.md files hold user-defined instructions and rules. Typical contents are coding standards, project architecture and workflows. You, the developer, write these files and check them into source control.

CLAUDE.md is one of two complementary memory systems in Claude Code. The other is auto memory, where Claude records learnings on its own, such as build commands and debugging insights. The dividing line is authorship: rules you decide on, like your team's standards, belong in CLAUDE.md because that is the form of memory the user writes.